**Q: We run a project management app, and each PM pastes their own version of a report template into Claude. How do we get consistent reports across the product?**

Back the feature with a Skill on the Claude API. A Skill is a folder built around a `SKILL.md` instruction file, uploaded once to your workspace and attached to `messages.create` calls with the code execution tool turned on. In a production app, this is how a team standardizes output across an entire feature.

Write your report rules into the Skill and have a daily status report endpoint attach it to each request. Every PM then gets the same structure, the same tone, and the same sections in the same order, and nobody copy-pastes a template into a prompt.